**Code review: a chief-of-staff agent for an Agent SDK workshop breakout**

The submission is a Python `config.py` for a breakout in Anthropic's `anthropics/agent-sdk-workshop` repository. The author wants an assistant that arranges meetings, checks claims in its drafts and gets better with use.

```python
TOOL_CATEGORIES = ["schedule"]
SUBAGENTS = ["writer", "verifier"]
MODEL = "claude-haiku-4-5"
```

**Line 1, `schedule`: approved.** This is the tool category intended for chief-of-staff and executive-assistant agents. It reads `calendar.json` and exposes `get_calendar`, `find_meeting_slot` and `draft_email`.

**Line 1, missing `memory`: change requested.** The stated goal includes improving over time, which is the use case for the `memory` category. Adding it brings in `save_memory` and `list_memories`, and it writes to `memory_store.json`.

**Line 2, `writer`: approved.** This sub-agent depends on no tool category, and the same is true of `summarizer` and `classifier`.

**Line 2, `verifier`: change requested.** The fact-checking sub-agent needs the `knowledge` category, which is not enabled. It would still run, but with nothing to work with, and the runner prints a warning when it detects such a gap. The same check applies to any later additions: `researcher` needs at least `knowledge`, and `procedure_runner` needs `ops`.

**Line 3, `MODEL`: question.** This setting picks the main agent's model. `"claude-haiku-4-5"` is the workshop's suggestion for speed, `"claude-opus-4-6"` is its suggestion for quality, and `"claude-sonnet-4-6"` is the default. Unless speed is the priority, begin with the default.

Suggested revision:

```python
TOOL_CATEGORIES = ["schedule", "knowledge", "memory"]
SUBAGENTS = ["writer", "verifier"]
MODEL = "claude-sonnet-4-6"
```